**Finding the BAA and guide links for HIPAA in Claude**

An admin looking for links to the Business Associate Agreement (BAA) and the guide for a Claude organization's HIPAA setup finds them in the Data and privacy area of Admin settings. Anthropic's Claude changelog pictures that area with both links and with the setting shown as enabled. That setting is the HIPAA configuration, which eligible admins can enable themselves but can't turn off afterward.